**Who validates the list of tabs?**

For a used-car dealership, an agent opens several listing sites side by side. The developer's driver, the code that operates the browser, tracks the tabs and describes them in a state report (`_browser_state` in Python, `browserState` in TypeScript). He assumed the SDK would catch bookkeeping mistakes, so he was surprised when the Claude API rejected a request after a tab closed.

The browser toolset, in beta in the Python and TypeScript SDKs, leaves most of this unchecked. It never verifies that tab IDs are unique, never checks how many tabs there are, and only sometimes checks that one tab is active. The API does enforce those rules and rejects a report that breaks them. His driver should make sure IDs are unique, the tab count is within the rules, and one tab is active before reporting.